Ravi learns best by copying a layout and adapting it. His first Claude Code plugin for a marketing agency will be tiny, but he expects it to grow and would like to see small and large versions side by side.

The plugin-structure skill in Anthropic's plugin-dev toolkit includes three example structures: minimal, standard and advanced. Ravi can begin from the minimal one and look at the standard and advanced layouts as his plugin gains components. Two reference docs supply the detail, component-patterns and manifest-reference, the manifest being the plugin's `plugin.json` file. The core `SKILL.md` is 1,619 words.

The skill lists trigger phrases, wordings meant to bring it into play, such as "plugin structure", "plugin.json manifest", "auto-discovery" and "plugin directory layout". Asking about the plugin directory layout is therefore a direct way for Ravi to reach it.